Accumulate-and-reconcile is the pattern for rendering Claude Managed Agents live previews, the incremental text sent during generation. The preview is kept in a scratch buffer keyed by `(event_id, index)`. On `event_start`, the client creates an empty entry for the announced `id`. On each `event_delta`, it appends `delta.content.text` to `(event_id, delta.index)` and renders the running text. Once the buffered `agent.message` arrives, the client matches it by `id`, discards the accumulated preview and renders the message's content.